**`tool()` in the TypeScript Claude Agent SDK**

`tool()` builds a custom tool, meaning a function of yours that Claude can call during a conversation. It is imported from `@anthropic-ai/claude-agent-sdk` along with `createSdkMcpServer`, while the schema builder `z` comes from `zod`. Its four arguments, in order, are the name, the description, the Zod input schema and the async handler.

```typescript
import { tool, createSdkMcpServer } from "@anthropic-ai/claude-agent-sdk";
import { z } from "zod";

const convert = tool(
  "convert_units",                             // name
  "Convert a value from one unit to another",  // description
  { value: z.number().describe("Value to convert") }, // Zod input schema
  async (args) => ({                           // handler
    content: [{ type: "text", text: `${args.value}` }]
  })
);
```